**`{ refuse }` from a `plugin.register` hook in Claude Code**

`{ refuse }` is the value a Claude Code policy mod returns from `plugin.register`, the event fired as another mod (a code-running plugin) loads. Its reach depends on the version. On v2.1.326 or later it keeps the whole plugin out, including its MCP servers and the hooks in its `hooks/hooks.json`. Earlier versions left out only the hooks module. A JavaScript policy mod written for an earlier version should add this line ahead of each refusal meant to stop only the mod:

```javascript
if (e.provides) return next({ ...e, provides: { ...e.provides, modules: [] } })
```